Downloading the newest files of a plugin through the Claude Enterprise Plugins API takes two steps. First find a concrete version ID. The plugin object carries `latest_version_id` for the most recent version and `served_version_id` for the one members get, and `GET /v1/organizations/plugins/{plugin_id}/versions/latest` also resolves the newest one. Then request the archive with that ID. The first step cannot be skipped, because the shortcut `latest` is valid for looking up a version but not for `GET /v1/organizations/plugins/{plugin_id}/versions/{version}/content`.